**Identifying why a Claude Tag Bundle listing failed**

A failed request for an organization's Claude Tag Bundles can come from two groups of errors. One group is the general HTTP errors that any Claude API method can return. The other is the set of codes particular to the beta List Bundles endpoint, `GET /v1/organizations/claude_tag/bundles`, such as `organization_level_scoped_api_key_required`. To read one of those particular codes, look in the response body under `error`, then `details`, at the field `error.details.error_code`.